A platform engineer at a manufacturer keys all her dashboards on computer login names. The second identity field in Claude's records is an email on some devices and a login name on others, and she would rather drop it.

Claude Desktop on third-party (3P) attaches two identity attributes to the records that it exports to her OpenTelemetry collector: `enduser.id`, the signed-in user's identity, and `process.owner`, the operating-system login name. Setting `endUserAttribution` to `false` removes the `enduser.id` identity. The change reaches beyond telemetry, because the key removes that identity from both the app and the export.

Her dashboards keep working, since `process.owner` is not controlled by `endUserAttribution` and is always present. One exception applies: a static `enduser.id` set in `otlpResourceAttributes` is still sent when `endUserAttribution` is `false`.